**Slice-level verdicts in a preserved-thinking migration**

Slice-level judgment means that a fix is kept or reverted according to results across the entire slice, the group of test conversations replayed to measure how often `thinking` blocks are invalidated. It applies when adapting Claude API request code to preserved thinking, the check on models such as Claude Fable 5.2 that ties each block to the history that produced it. A sharp improvement or a sharp decline in a single conversation is never the basis for the verdict, in either direction.